The UI State and Components System is part of the email-agent demo in the anthropics/claude-agent-sdk-demos repository. It lets a developer build UI components for the email agent that are both persistent and interactive. These components display structured data and also manipulate it. The demo includes a complete example built on the system, a Task Board that arranges tasks in Kanban columns labeled To Do, In Progress and Done.